# Post-incident review: archived session files lost in a second upgrade

This review describes a hypothetical failure in a Docker Compose deployment of self-hosted Claude Managed Agents.

**What happened.** A team rolled back to a 0.16.x release after a bad upgrade. Users then reported that their earlier files were gone from `/workspace`, the directory that holds a session's files. The operator found the cause quickly: releases 0.16.x and earlier don't mount session volumes, the Docker volumes that hold those files. The volumes were still on disk, and the operator copied out the files that users requested.

Later the team fixed the original problem and upgraded again. Active sessions got their files back in `/workspace`, in the state they had before the rollback. A user then asked for a report from a session that had been archived. Its volume no longer existed.

**Why it happened.** The upgrade after such a rollback sorts volumes into two groups. Volumes of sessions that were archived, deleted, or lost in a database restore are deleted. Volumes of all other sessions return to `/workspace`.

**The mistaken assumption.** The team had set `CMA_SANDBOX_WORKSPACE_KEEP=0` for the rollback. That setting turns off idle cleanup, the feature that deletes a session's `/workspace` files after a set idle time. The operator believed that nothing could be deleted while it was off. The upgrade, however, removes the volumes of archived, deleted, and restore-lost sessions whether idle cleanup is on or off.

**Corrective action.** The upgrade runbook now has a step before the upgrade itself: copy the volumes of every session that was archived, deleted, or lost in a restore.